**How to write and check event handling with Zoom's `@zoom/rivet`**

These steps cover event handling in Rivet, Zoom's JavaScript package, using the patterns and links that the Zoom plugin's Rivet Reference Map gives. The map is part of the rivet-sdk skill in that partner-built Claude plugin.

**Step 1: Start from the subscription pattern.** In `@zoom/rivet`, a subscription passes an event name and a handler to the `event` method of the client's `webEventConsumer`:

```
client.webEventConsumer.event(eventName, handler)
```

**Step 2: Consider an event shortcut.** The package also has shortcuts for events. The map gives `onSlashCommand`, `onButtonClick` and `onChannelMessagePosted` as its examples, and it presents them as examples, not as a complete list.

**Step 3: Consult the canonical documentation.** The map's own entries are brief, and it treats three locations as canonical for Rivet. The TypeDoc reference is at zoom.github.io/rivet-javascript/modules.html. The JavaScript docs are at developers.zoom.us/docs/rivet/javascript/, one level below the product docs at developers.zoom.us/docs/rivet/.

**Step 4: Validate against Zoom's repositories.** For validation, the map lists four GitHub repositories. Three of them are samples: `zoom/rivet-javascript-sample` is the Rivet sample app, `zoom/isv-rivet-starter` is the ISV starter sample, and `zoom/Rivet-Server-Sample` is the Rivet server sample. The fourth, `zoom/rivet-javascript`, contains the source of the package.